**Briefing: terms and controls for Sana from Workday in Claude**

*Subject.* Sana from Workday is a plugin listed in the Claude marketplace. With it, people get answers from Workday and take action in Workday while staying in Claude, without switching tools.

*Governing agreements.* Two agreements apply to use of the plugin. One is the customer's Workday Universal Main Subscription Agreement, abbreviated UMSA. The other is the End-User License Agreement, published at https://www.workday.com/en-us/legal/end-user-agreement.html.

*Scope of features.* What the plugin can do for a given organization depends on that organization's entitlements and configuration. Both conditions are stated in the marketplace listing.

*Data visibility.* The listing states that "Sana uses only the Workday information each person is allowed to see." The limit is set per person.

*Rules on answers and actions.* The listing also says that "The same permissions, approval chains, and business rules apply to every answer and action." By this account, an action requested in Claude remains subject to the approval chains that apply in Workday.

*Confirmation of writes.* One of the plugin's included skills, `workday-agent-dialogue`, adds an instruction about writes made by an agent. The skill is meant for a specific moment: Workday routing has already selected an agent, and the message to that agent has not yet been sent. At that point it tells Claude to confirm an agent write with the user. It also tells Claude to batch related parts into one message.